Deciding whether to keep serving a restricted end customer on Claude Platform starts with asking whether the restriction has an end date. If it does, you don't need to stop serving them, and the restriction might cover only some models. To find that date, open the entry in the user profile's `enforcement_actions` list and read `expires_at`, which states when the action ends by itself and is `null` when no end date exists.